Would moving half of 300 plugins into a second Bundle let Claude Tag load them all in one session? No. Loading stops at 200, however many Bundles supply the plugins. This session-wide total, one of the plugin limits for Bundles in the Claude Tag API (in beta, for Claude Enterprise organizations only), is the limit on plugins that a session loads across all of its Bundles.